**`ArnNotEquals` inside `OnlyNamedRolesMayRemove`**

`OnlyNamedRolesMayRemove` blocks `sts:AssumeRole` for any AWS principal when both conditions below hold: the requested source identity is the role's removal identity, and the caller's ARN is missing from its removal callers. The review-only Amazon S3 Terraform file for Enterprise Frontier Safeguards (EFS) thereby leaves that identity, on the transcripts or review role, to the named callers alone.

```hcl
Sid       = "OnlyNamedRolesMayRemove"
Effect    = "Deny"
Principal = { AWS = "*" }
Action    = "sts:AssumeRole"
Condition = {
  ArnNotEquals = {
    "aws:PrincipalArn" = each.value.removal_callers
  }
  StringEquals = {
    "sts:SourceIdentity" = each.value.removal_identity
  }
}
```